A client or server that created an MCP (Model Context Protocol) task, the durable record of a request's execution state, may want it and its results removed explicitly. In SEP-1686, the 2025-10-20 proposal preserved as history of the `2025-11-25` specification's experimental tasks feature, that party sends `tasks/delete` with the task ID in both `params.taskId` and the related-task metadata:

```json
{"jsonrpc":"2.0","id":6,"method":"tasks/delete","params":{"taskId":"<id>","_meta":{"modelcontextprotocol.io/related-task":{"taskId":"<id>"}}}}
```

The reply's `result` has a single member, `_meta`, echoing that ID:

```json
{"jsonrpc":"2.0","id":6,"result":{"_meta":{"modelcontextprotocol.io/related-task":{"taskId":"<id>"}}}}
```

The receiving party may accept or reject the deletion at its discretion.